**Duplicate, error, staff and redacted migration failure reasons**

`already_member_of_target`, `already_migrating`, `migration_failed`, `anthropic_staff_action` and `migration_blocked_redacted` are `failure_reasons` values on the Claude Compliance API's `account_migration_failed` activity, which concerns a personal Claude account moving into an organization. `already_member_of_target` means the migration already happened, and `already_migrating` means another migration of the same account is in progress. `migration_failed` means an error stopped the migration, while `anthropic_staff_action` means Anthropic staff stopped it. `migration_blocked_redacted` stands in for every reason that is not shared with the organization.